The returns bot of an online shoe store, built on `claude-opus-5-6`, had its system prompt edited mid-conversation by a deploy. The developer expects the stored summary to be rejected and writes code to regenerate it. The summary turns out to be fine.

When a condition for preserved thinking is broken, the Claude API still accepts the compaction block (the summary produced by compaction, beta header `compact-2026-09-04`) on later requests. The failure lands on the thinking in the kept turns after the block, on the first later request that sends it. Regenerating can fail too: a compaction request runs the prefix check, which compares thinking blocks with the conversation that produced them, on the thinking it carries. A changed `system` or `tools`, or an edited message, can fail that request.

What happens then is governed by `thinking.block_binding.prefix_mismatch_behavior`, which needs the `thinking-binding-controls-2026-08-01` beta header.